Kyle Mitchell, an engineering lead, wanted certain actions to stay off the table even when a developer asked the agent for them directly. Claude Code's auto mode, where a classifier screens tool calls, has hard denies for this. Data exfiltration, like sending your code or secrets somewhere external, sits in a category the classifier is designed never to approve. Someone who really needs such an action has two options: switch out of auto mode, or run the command themselves. Anthropic says hard deny rules are customizable via settings, so an organization can add rules that are never allowed even when its own users request them. Hard denies are among the recent auto mode safety features Anthropic listed in August 2026.